A freelance developer named Tomás maintains a booking tool for a yoga studio. Now and then a call to create a Zoom meeting fails, and he wonders whether to wrap every call in a loop that simply tries again.

The Zoom plugin's guide "Automatic Skill Chaining: REST API + Webhooks", in anthropics/knowledge-work-plugins, says the answer depends on the status code. Responses of `429` or `5xx` should be retried with jitter, meaning a random variation in the wait between attempts. A `4xx` business error should not be retried blindly.

The guide's Node.js example checks the result of the create-meeting call like this and passes any failure straight back:

```js
const data = await z.json();
if (!z.ok) return res.status(z.status).json(data);
```

Tomás can branch on `z.status` at that point, retrying `429` and `5xx` with jitter and returning other `4xx` errors to the caller.